The owner of a plumbing company that serves three towns wants to know which parts of his website get looked at when it is reviewed for search and AI visibility. Is it only the front page?

The audit checklist of the seo-ai-visibility skill, part of Anthropic's Small Business plugin, lists eight targets to fetch. They are the homepage, each service or category page, location pages, the contact and about pages, recent blog or resource items, and three files: `/robots.txt`, `/sitemap.xml` and `/llms.txt`.

The checklist gives reasons. `/robots.txt` holds the rules for crawlers, the programs that fetch web pages automatically, including AI crawlers. `/sitemap.xml` shows whether pages are discoverable at all. For the plumber, the location pages deserve attention, because the checklist says local search depends on those pages existing and being distinct from one another.